**Prefill limits on Claude 4.5 and earlier models, all three**

A prefill, the developer-written `assistant` message at the end of `messages` in the Claude Messages API, has three limits on Claude 4.5 and earlier models.

| Condition | Result |
| --- | --- |
| The prefill ends with whitespace | 400 error |
| The request also sets `output_config.format` (structured outputs) | 400 error |
| The request also sets `thinking.type` to `enabled` (extended thinking) | No error; thinking is treated as off and no `thinking` block is returned |

For either 400 error, the error's `message` states the cause.